**Claude 5 and later: thinking without a `thinking` parameter**

Claude 5 and later models reason before answering by default, so a Claude API request does not have to ask for it. That default is not shared by every model: on some, thinking stays off until the request sets `thinking`. The difference affects billing, because thinking counts as output. A request that was written for an off-by-default model and is sent unchanged to a Claude 5 or later model pays for the thinking that the newer model does.